Anthropic-managed storage is where a workspace's Sealed Safety Data might go while a change to customer-owned storage is still pending in Enterprise Frontier Safeguards (EFS, in beta). Customer-owned storage means a bucket in your own cloud account. Claude Platform has one exception, for an existing workspace on Legacy Zero Data Retention (ZDR) receiving its first bucket. For that workspace, what Anthropic retains before the change takes effect doesn't exceed what it retains on Legacy ZDR.